**I want a Claude Code mod to ping me when Claude finishes a turn in the main conversation, but not when I interrupt it. How would you write that?**

Hook `turn.complete`, filter for the main uninterrupted turn, and fall back to a toast when no notification with text went out:

```javascript
on('turn.complete', ($, e, next) => {
  const isMainTurn = e.agentId === undefined && !e.isAborted
  const fallBack = () => $.ui.toast('Turn finished')
  if (isMainTurn) {
    $.ui.notify('Turn finished').then(sent => {
      const hasText = sent.isSent && sent.channel !== 'terminal_bell'
      if (!hasText) fallBack()
    }, fallBack)
  }
  return next(e)
})
```

The `terminal_bell` check exists because that channel only rings the bell. Passing `fallBack` as the second argument covers a rejected call. The hook returns `next(e)` without waiting for the notification, because the user's `Notification` hooks run first and can take a while.